What should a TypeScript program keep after sending a PDF to the Claude Files API, so that it can inspect or remove the file later? It should keep the `id` field of the object that `client.files.upload()` returns. That value, a string like `file_011CNha8iCJcU1wXNR6q4V8w`, is passed directly to `client.files.retrieveMetadata` or `client.files.delete` (SDK 0.119.0 or later, no beta header).

```typescript
// uploaded is the awaited result of client.files.upload()
const fileId = uploaded.id;

const meta = await client.files.retrieveMetadata(fileId);
console.log(meta.filename, meta.size_bytes);
```